**Decision guide: new template, revision or accessibility work?**

Email Template Design – Automations.app is a Claude marketplace plugin for building HTML email templates that are reusable and responsive, meaning that they adapt to different screens. It is listed for newsletters, launches, ecommerce and transactional messages. The plugin's abilities come as named skills, and three of them answer three different starting situations.

**You need a template for a campaign.** The fit is `campaign-html-template`. It creates responsive templates for announcement, launch, promotion, seasonal and holiday emails. Its description carries a limit: the skill works without fabricating offers, dates or urgency.

**You already have an HTML email template, or a mockup that you own.** Choose `edit-reusable-email-template`. This skill revises existing work, and while doing so it preserves four things: approved copy, links, brand and reusable blocks. Note the word "owned" in its description, which applies to the mockup being revised.

**Your template needs to be easier for everyone to read and use.** That is the job of `accessible-email-template`, which improves email template accessibility. It addresses:

- logical reading order
- headings
- alt text (the written description attached to an image)
- contrast
- dark mode
- usable links and buttons

A quick way to tell the three apart is by the verb in each description. The campaign skill creates, the edit skill revises, and the accessibility skill improves. The first two also state a restraint: one does not make up offers, dates or urgency, and the other keeps approved material in place.